**Confining Claude Code's writes to the working directories**

To stop Claude Code from writing anywhere outside a session's working directories, one permissions setting does the job. It has a second effect to plan for: Claude Code's own settings files can't be written during a session in which it is on. The setting is `permissions.blockWritesOutsideWorkingDirectories`, and an attempt to change a settings file under it fails with `Writes to Claude Code settings files are blocked while permissions.blockWritesOutsideWorkingDirectories is on`.